A typical TRES Finance issue list has a few HIGH severity `missing_fiat` entries (sub-transactions with no fiat price) and a large number of LOW severity `result_was_rounded` entries (minor rounding in the calculation). Given that usual mix, the LOW entries are reduced to a single count, and the HIGH ones are placed at the top of a list grouped by severity. Claude is given this presentation rule by tres-cost-basis, the cost basis skill of the TRES Finance plugin for Claude Code.